A nonprofit's developer builds a tool that allocates Claude spend to grants, using a code on each claude.ai project. A program manager asks whether the figures prove that the work really was for that grant.

They do not. In Usage and Cost Analytics API reports by project and project tag (beta, for Claude Enterprise organizations with access to project tags), both dimensions are self-reported. People pick the project they work in, and people pick the tags on it, each one a key and value such as `cost_code` and `CC-4410`. Claude performs no check that the work belongs to that project or that tag.

A staff member who drafts a newsletter inside the wrong project therefore adds cost to that project and to the value it carries at the time. The report is still the right tool for chargeback, but the nonprofit has to confirm for itself that people choose projects and tags correctly.